`claude-api`, Anthropic's open-source Agent Skill, supplies these Messages API topics to Claude:

- SDK installation, quick start, common patterns and error handling, specific to the project's language.
- Tool use guidance, with the beta tool runner where it is available.
- Streaming patterns for chat UIs and incremental display.
- Offline batch processing at 50 percent cost.
- Prompt caching: prefix-stability design, breakpoint placement and a silent-invalidator audit.
- Current model IDs, context window sizes and pricing.
- Common pitfalls when integrating with the API.